Two colleagues at a travel agency keep arguing about which Claude setup their itinerary checker needs. They have been trying combinations at random and judging the answers by eye.

A fixed procedure on the Claude API settles it. It relies on an eval, a test set with a quality bar, and on `effort`, the parameter that scales how many thinking and tool-use tokens a model spends.

1. Start with the baseline model and lower `effort` step by step, running the eval each time.
2. If the eval still passes at `low`, drop one model tier.
3. Reset `effort` to `high` and repeat.

The goal is the cheapest model and `effort` combination that still clears the bar. In the Claude Cookbook's August 9, 2026 guide, the ladder ran Opus and then Sonnet at `high`, `medium` and `low`, followed by Haiku 4.5, which takes no `effort` parameter.